The `links` list in the Python pagination example of the `fhir-developer` skill, from Anthropic's Claude for Healthcare plugin, holds the navigation links of a FHIR search response. It always begins with a `self` link. A `previous` link is appended only when `_offset > 0`, using the offset `max(0, _offset - _count)`. A `next` link is appended only when `has_more` shows that more results exist, using `_offset + _count`. Here `_offset` is the starting index and `_count` the page size.

```python
links = [
    {"relation": "self", "url": f"{base_url}?{params}&_offset={_offset}"}
]

if _offset > 0:
    prev_offset = max(0, _offset - _count)
    links.append({"relation": "previous", "url": f"{base_url}?{params}&_offset={prev_offset}"})

if has_more:
    links.append({"relation": "next", "url": f"{base_url}?{params}&_offset={_offset + _count}"})
```